**`If other sessions work and this one keeps failing, start a new session.`**

This sentence can close an error in Claude Desktop 18.19841.1 or later, in a third-party (3P) deployment that sends requests through an LLM gateway to a model provider. It belongs to the case where every message in one conversation fails while new conversations work. A user in the Code tab sees the error's text by selecting **View details** on the error card.